**So I've got video working in my Zoom Video SDK web app through the media stream. I assume chat and cloud recording are methods on that same stream object too?**

They aren't. The Zoom Video SDK for Web reaches those features through feature clients, which are separate objects you get from the main `client`. Chat, recording, live transcription and commands each have their own getter:

```javascript
client.getChatClient().send(message)
client.getRecordingClient().startCloudRecording()
client.getLiveTranscriptionClient().startLiveTranscription()
client.getCommandClient().send(text)
```

The first line sends a chat message, the second starts a cloud recording, the third starts live transcription, and the last sends a command as text over the command channel.